**A teammate says eager tool runs fire before our URL policy gets a look. Should we keep the flag off?**

Your teammate is mistaken. In the beta browser and computer toolsets of the Python and TypeScript SDKs, `run_tools_eagerly` (`runToolsEagerly` in TypeScript) changes when a call can begin, and the checks stay in front of it. The SDK calls your URL policy, your file policy and `confirm`, your approval callback, before the call runs.

The timing of `confirm` is what shifts. The SDK may invoke it while Claude's response is still streaming, so an approval request can arrive before the reply is complete. A better reason for caution is that a started call can't be taken back if the response is then cut off.